## `annotations` for a tool that saves a file

The `annotations` of an MCP tool that saves a file received from Claude should contain three things: a `title`, `readOnlyHint: false`, and `destructiveHint: true`. A tool named `save_to_folder` uses:

```json
"annotations": { "title": "Save to folder", "readOnlyHint": false, "destructiveHint": true }
```

The rule is part of designing a connector tool with a file argument, which is an argument marked with `x-mcp-file`. Such tools rely on `io.modelcontextprotocol/files`, an experimental MCP extension that is expected to have breaking changes.